**Learning the Managed Agents webhook types by counting**

Grouping by number makes the `data.type` values of Claude Managed Agents webhooks easier to recall. These names belong to webhooks only; SSE stream events use a separate namespace.

**Eight prefixes.** Every type begins with `session`, `vault`, `vault_credential`, `agent`, `deployment`, `deployment_run`, `environment` or `memory_store`.

**Six deployment events.** A scheduled deployment sends `deployment.created`, `deployment.updated` (such as a schedule edit), `deployment.paused` (requested or automatic), `deployment.unpaused` (the schedule resumes), `deployment.archived` and `deployment.deleted`. Archival can be direct or a consequence of archiving or deleting the agent.

**Four session statuses.** `session.status_run_started` marks each move into `running`. `session.status_idled` means awaiting input or paused at the session budget, and with async tools it might not fire for a call that waits on you. `session.status_rescheduled` means an automatic retry after a transient error. `session.status_terminated` means the session ended, successfully or with an error.

**Four credential events.** Vault credentials send `vault_credential.created`, `vault_credential.archived`, `vault_credential.deleted` and `vault_credential.refresh_failed`. Archival and deletion can be direct or inherited from the vault, a deleted credential leaves nothing to fetch, and the refresh failure concerns MCP OAuth credentials.

**Four update events.** The `.updated` suffix exists for `session`, `agent`, `deployment` and `environment`.

**Three memory store events.** They are `memory_store.created`, `memory_store.archived` and `memory_store.deleted`. The first fires for a store you create and for a clone of one of your stores made by an Anthropic-operated process. There is deliberately no `memory_store.updated`; tracking changes to individual memories requires polling the memory-versions endpoints.